**A retry loop that never revives the task**

A developer of a code-migration tool notices that some long conversions stall. His recovery script tries one nudge after another: a chat message, then an interrupt, then another message. The messages return 400, the interrupt does nothing, and the conversion stays idle.

These Claude Managed Agents sessions report `stop_reason: budget_reached`, meaning consumed list cost hit the cap they were created with. Once a session is paused there, no event of any type resumes it. A `user.message` is refused, and a `user.interrupt` is accepted and ignored.

The fix lies on the session itself: update its budget, either to a value above the consumed list cost or to `"budget": null`. When the update is accepted, the paused work resumes automatically. The script needs no follow-up message to restart the migration, so the nudges can be replaced with that single update.